Nobody can be certain at the start of a self-hosted Claude Managed Agents rollback which release will be launched next or which method will finish the job. An attempt to redeploy the old release may end with restoring a backup. To keep sessions' `/workspace` files safe in each case, the operator edits both sets of configuration files, old and new, and disables idle cleanup, the feature that deletes those files once a session has been idle for a set time. This step belongs in every rollback.